Some credentials in a Claude Tag Bundle are out of reach for updates and deletes through the Claude Tag API, a beta for Claude Enterprise organizations only. Credentials whose type the API is unable to add fall into this group. They are called read-only credentials, and code can spot them by checking for `true` in one field: `read_only`, written `ReadOnly` in C# and Go and `readOnly` in Java and PHP.